An interface with room for only one usage number can let the server choose which meter to show. In the TypeScript Agent SDK's experimental `/usage` report type, `SDKUsageReport`, the chosen row in `rate_limits.limits` has `is_active` set to `true`. The meter's color can come from the row's `severity` string, for example `normal`, `warning` or `critical`.

```typescript
function indicator(report: SDKUsageReport) {
  const row = report.rate_limits?.limits?.find((r) => r.is_active);
  return row && { percent: row.percent, severity: row.severity };
}
```

On SDK versions earlier than v0.3.277, rows could lack `severity` and `is_active`, since both were typed as optional and nullable.